A freelance consultant manages ads for a landscaping company and a yoga studio. The landscaper just emails her spreadsheets, while the studio's account is one she works in directly. She needs help that fits both arrangements, and she wants to see any edit before it happens.

Google Ads and Meta Ads Skills by PaidSync.ai, a plugin in the Claude marketplace, offers two ways of working. Its skills can read exports the user supplies, which suits the landscaper's spreadsheets. They can also work live through the PaidSync connector bundled with the plugin, which connects to `mcp.paidsync.ai`, and that suits the studio. On edits, the listing says the skills ask for the user's approval before any change. By that description, she gets to accept or decline a change to the studio's account before it is made.